**Q: I'm looking at backtests.md in Anthropic's Binder Gauntlet skill. Those PD-L1 scores come from binding assays, right?**

They don't. Binder Gauntlet is the miniprotein binder design skill in Anthropic's anthropics/life-sciences repository, and its back-tests page reports computed values only: structure-predictor confidence, plus descriptors calculated from sequences and structures, all for public reference proteins. The page states that nothing on it is a binding, expression, stability or safety measurement, and that no reference protein was assayed for it. It also contains no design from any session. If you want results from real runs, those live in `example-run/` and `evals/`, and never on the back-tests page.